**Q: Doesn't every sub-agent need at least one tool to be worth having? Mine only rewrites text.**

No, a sub-agent with zero tools is fine. In Anthropic's Agent SDK workshop (anthropics/agent-sdk-workshop, Python), a specialist that can do its job from its prompt alone gets an empty list in the `tools` field of its `AgentDefinition`, the object that defines the sub-agent. The workshop's translator example works this way. It receives text and a target language, produces a translation, and calls nothing along the way:

```python
tools=[],  # translator works from the prompt, no tools needed
```

A text-rewriting specialist that gets everything it needs from its prompt fits the same pattern, so set `tools=[]` for it as well.